**New to this: what does the "Test setup" button really do to my S3 bucket when I connect it for Enterprise Frontier Safeguards? Is it read-only?**

Not entirely. "Test setup" reads the bucket's configuration and tries the IAM roles that the Enterprise Frontier Safeguards (EFS) template created. Some of those tries are meant to be refused, so a refusal is not in itself a fault.

It also does a little writing. One small test object is written, read and deleted under `verify/` or `safeguards-data/verify/`. The check for transcripts writes and deletes an object under `transcripts/test-setup/`. Later checks do the same things, so expect this activity after the first test too.